The FreshTrak mobile app from Mid-Ohio Food Collective was planned to carry an assistant built on the Claude Developer Platform. Anthropic's case study said it would help someone needing housing, rent, food and childcare assistance find resources in their own language and understand what each program asks of them, and would coordinate care through the Food Collective's 211 and housing data connections. A central Ohio pilot was being scoped. Helping prepare paperwork for SNAP, Medicaid, housing and utility assistance was a future capability the team was working to build, test and validate with the agencies involved, to see whether it works and belongs in the platform.